`group.id` is the field to use as a database or join key for data from Claude's Rate Limits API in the Admin API. It never changes, and a given rate limit group has the same `group.id` in every organization and on every workspace override. The other candidates fall short. The entry's own `id` differs per organization. `models` changes when Anthropic moves a model between groups. `display_name`, such as `Claude Sonnet 4.x`, exists for display only and might change.